Missing macOS permissions do not have to block a first, browser-only task in Anthropic's computer-use-best-practices demo, because only the desktop `computer` tool needs them. A user can still see permission warnings without treating them as fatal by running the preflight this way:

```bash
python -c "from computer_use.preflight import check_and_warn; check_and_warn(require=False)"
```

The function involved is `check_and_warn` in `computer_use.preflight`, and the `require=False` form is the one used in the demo's `first-run` skill in the claude-quickstarts repository.